**From individual tools to an `mcp_servers` entry**

After several custom tools are written as async functions with the `@tool` decorator, they are grouped before being handed to an agent. The `mcp_servers` option of `ClaudeAgentOptions` receives the group as a single server object keyed by a name. Here `research_server` bundles the research tools of Anthropic's agent-sdk-workshop guided demo:

```python
mcp_servers={"research": research_server},   # bundle of tools
```

In the Claude Agent SDK for Python, the function that produces such a bundle is `create_sdk_mcp_server()`.